# Questions and answers: artifact types, apps and capabilities in the Claude Compliance API

These answers refer to true/false flags in the `settings` array returned by `GET /v1/compliance/organizations/{organization_id}/settings`, which reports the settings in force for an organization.

**How do I tell whether members can build dashboards?**
Read `artifact_type_dashboards_enabled`. It stands for Anthropic's built-in Data type, of which dashboards are an example.

**Do the other built-in types have flags too?**
Yes, one each: `artifact_type_design_enabled`, `artifact_type_docs_enabled`, `artifact_type_motion_enabled`, `artifact_type_sheets_enabled`, `artifact_type_slides_enabled` and `artifact_type_whiteboard_enabled`.

**Is standalone Claude Design covered by `artifact_type_design_enabled`?**
No. That flag concerns artifacts of the built-in Design type. Standalone Claude Design is reported by `claude_design_enabled`.

**Which flag covers recording in Motion?**
Creating Motion artifacts is `artifact_type_motion_enabled`. Recording has a flag of its own, `artifact_motion_record_enabled`, which tells whether members can record screen, camera and microphone and add that recording to a Motion artifact.

**Can an artifact use Claude or a connector?**
For Claude, see `ai_powered_artifacts_enabled`. For connectors, see `artifact_connectors_enabled`.

**Where is installing an artifact as an app reported?**
In `artifact_install_as_app_enabled`, which tells whether members can install artifacts as apps in Claude Desktop.

**What may an installed app ask a member for?**
Two flags answer this. Requests to use desktop features, notifications and keyboard shortcuts among them, come under `artifact_app_permissions_enabled`. Requests for full access to the member's computer come under `artifact_app_full_access_enabled`. Both describe what an installed app is allowed to ask members for.